**What must happen before an MCP App's embedded site loads**

When a website inside an MCP App doesn't load in Claude, check who has to permit it. If the MCP server was added by URL as a custom connector, the person must allow the site in a conversation first, and this works only where it is available. If the server came from Anthropic's directory, the listing decides: it must be Verified and must allow the site's origin. These are the loading rules for embedded websites in custom and directory connectors.